Over two years, a ferry operator's services have ended up pinned to different Opus versions, all reached through Claude Models on Google Cloud (Anthropic managed). The platform engineer plans to let models consult a stronger model for a plan during long timetable rebuilds, and needs to know which versions come into question.

The advisor tool does this: an executor model calls on an advisor model mid-generation. On this platform it is in beta on the Messages API, enabled by the beta header `advisor-tool-2026-03-01`. Six Opus models are listed: Claude Opus 5.6, Claude Opus 5.5, Claude Opus 5, Claude Opus 4.8, Claude Opus 4.7 and Claude Opus 4.6.

Claude Opus 5.6 is a Covered Model. It requires 30-day data retention unless the organization qualifies for zero data retention with it; otherwise the request fails. Claude Opus 5.5 is not a Covered Model and can advise the same executors.